`cacheScope: "private"` in the Model Context Protocol (MCP), specification version 2026-07-28, marks a response as containing private data that is not meant to be shared between callers. A cached copy MAY be reused within the same authorization context, but caches MUST NOT be shared across authorization contexts, so a different access token requires a different cache. The value fits `resources/read` results that depend on the authenticated user, and filtered list results that vary per user.